A backend that uploads documents on behalf of many users needs its own record of which user owns which document, because Anthropic's storage does not scope files to end users. Nor does it scope them to conversations or sessions. In the Claude Files API, every API key that can access the workspace can access all the files in that workspace. The application therefore holds the user-to-file mapping itself and handles file IDs only as server-side references.